A developer at a lending company has been asked for a small internal tool. Loan officers want to type "What risk factors does this company have?" and get an answer drawn from a borrower's massive financial report. The developer can already send questions to Claude. What he hasn't worked out is how the right part of the report reaches Claude.

That gap is the problem that Retrieval Augmented Generation (RAG) addresses. To answer a specific question about a very large document effectively, Claude needs the right information from that document in its prompt. RAG is the technique for getting it there: the application locates the sections relevant to the question and includes those in the prompt. For the loan officers' question, this means finding the report's material on risk factors and sending it to Claude with the question.